**Q: I want Claude to run tests before it finishes. If I paste in hookify's example rule for that unchanged, it's enforced straight away, yes?**

Not as written. The example `require-tests-run` in the README of Anthropic's hookify plugin is set to `enabled: false`, and the README says to enable it only when you want strict enforcement.

```markdown
---
name: require-tests-run
enabled: false
event: stop
action: block
conditions:
  - field: transcript
    operator: not_contains
    pattern: npm test|pytest|cargo test
---

**Tests not detected in transcript!**

Before stopping, please run tests to verify your changes work correctly.
```

Once you set `enabled: true`, the rule triggers on the `stop` event, when Claude wants to stop. It blocks Claude from stopping if no test commands appear in the session transcript.